**Q: LiteLLM user here. Should I expect trouble with timeouts on Claude Opus 5.6?**

Possibly, so raise your timeout. On Claude Opus 5.6, each thinking summary (the summarized form of the model's reasoning) arrives only after the reasoning has ended. The advice to raise the timeout applies to LiteLLM and to any other client that waits for text.

The same timing matters if your interface streams those summaries to users, because a summary no longer appears while the model is still reasoning. You have two options there: show progress in some other way, or replace the summaries with thinking titles, which are in beta. Check this when you migrate Messages API code from Claude Opus 5.5, earlier Opus models back to 4.1, Claude Sonnet 5.5 or Claude Sonnet 5.